**How a Redshift Data API request names its action**

Since all requests share one method and one path, `POST /`, the operation being invoked has to be named elsewhere. A header does that job, holding `RedshiftData.` followed by the action name, alongside a content type of `application/x-amz-json-1.1`:

```
Content-Type: application/x-amz-json-1.1
X-Amz-Target: RedshiftData.ExecuteStatement
```

Such requests go to `https://redshift-data.${AWS_DEFAULT_REGION}.amazonaws.com/`. That address is the endpoint of the Amazon Redshift Data API, as given in the redshift plugin of Anthropic's claude-tag-plugins repository.